Does an agent lose its history and sandbox when its session runs out of allowed spend? In Claude Managed Agents it keeps both, because the platform pauses the session instead of terminating it. The interrupted task picks up again on its own as soon as the spend cap, called the session budget, is either changed or removed. A client recognizes this state by the status `idle` combined with a `stop_reason` of `budget_reached`.